**Q: I review the permissions of every Slack app before approving. What does the Claude app ask for, and can I reuse the list I wrote down from an earlier install?**

The Claude Slack app requests bot scopes that cover:

* reading and posting in channels it's a member of
* reactions
* files
* canvases
* user lookup
* public-channel search

Don't rely on the old list, because the set of scopes can change between releases. Slack's install consent screen displays the full current list, and it's the canonical reference, so check what it shows at the time you approve.